The word "quantum" can mean a discrete unit of physical quantity, concepts from quantum mechanics, something extremely small or subatomic, or quantum computing applications. A Claude model such as "claude-haiku-4-5", handling a request to the Anthropic API, first represents all of those meanings in one long list of numbers for the token, the chunk of text holding the word. That list is an embedding. Claude next adjusts the numbers using neighboring words to highlight the appropriate definition, a stage called contextualization.